**Q: What caps will I hit inside a SOQL query itself? Paging, relationship depth, that kind of thing.**

The Salesforce reference in the `salesforce-api` skill (`anthropics/claude-tag-plugins`) lists several hard limits for SOQL, Salesforce's query language. `OFFSET` tops out at 2000. Queries using `FIELDS(ALL)` or `FIELDS(CUSTOM)`, which expand to groups of fields, need a `LIMIT` of 200 or less (an `Id IN (...)` list can also bound them to 200 rows). Parent traversal, meaning dot paths such as `Account.Name`, reaches 5 levels. Subqueries on child relationships can nest up to 5 levels; on older API versions that figure was 1. This query stays within the field-group cap:

```
SELECT FIELDS(ALL) FROM Account LIMIT 200
```